**Q: Many of my users don't read English. Is the MCP Server Card Working Group going to specify translated or localized card content?**

Not for now. Internationalization (i18n) of Server Card content is listed as out of scope for the MCP Server Card Working Group, the Model Context Protocol group that defines what a Server Card is, its format and how clients discover it. The exclusion comes with a condition: it applies until an i18n approach is defined for MCP as a whole. The charter therefore ties localization of Server Card content to a protocol-wide approach, and the Working Group does not take it up ahead of that.